`AADSTS50076` from Claude's Microsoft 365 connector means that a Microsoft Entra Conditional Access policy required multi-factor authentication (MFA) on a server-side request. Disconnecting and reconnecting Microsoft 365 clears it, and the Microsoft 365 connector security guide covers cases where it keeps happening. `AADSTS50158` means that a policy required an external security check, such as a third-party MFA provider or terms of use. The Conditional Access tab of the failed sign-in log entry can show which policy asked for that check.